**Q: New to this. If we self-host Claude Managed Agents, can Anthropic log in to our server to troubleshoot? And does the server open connections to our workers?**

The answer to both is no. Anthropic has no remote access to a self-hosted Claude Managed Agents server, and it has no remote access to the server's log either.

As for workers, the connection runs in the other direction. Workers are the programs that take work from the server and run the agent's shell and file tools in your sandboxes. They connect to the server, as your applications do. The server never connects to a worker.